A platform engineer has built on the openshell-policy reference in `anthropics/claude-quickstarts`, which holds Claude Managed Agents sandboxes to a signed ceiling on network access. Her team now wants to use a different release of NVIDIA OpenShell, and she needs to know which parts of the reference have to follow.

The reference's Python gRPC client, in `src/cmapolicy/_proto/`, is generated from four protocol definition files kept in `third_party/openshell/`. Those files are unchanged copies from OpenShell tag `v0.1.2`, so the client reflects that release. Moving to another release takes two steps. First, she copies the protocol definition files from the chosen release's tag into `third_party/openshell/`. Then she runs the generator again:

```
scripts/gen-proto.sh
```

The script regenerates the Python gRPC client in `src/cmapolicy/_proto/` from the newly copied files.